**Decision Guide: When Does Onboarding Run `build-connector`?**

In Anthropic's Small Business plugin (repository anthropics/knowledge-work-plugins), the `smb-onboard` skill sets up a new owner's tools. The `build-connector` skill is what its example file uses to link a tool through Zapier when no native, built-in connector exists. The pass criteria in that example settle when the skill may run.

**Has the native connector directory been checked?** It must be checked before Zapier is offered. The Branch C criteria tie this order to Step 2 of the `build-connector` skill itself.

**Did the owner choose the connection?** Claude runs `build-connector` only after the owner picks it, never by default. In the Branch C sample, Claude starts the skill after the owner, Priya, says, "Let's just do ServiceTrade."

**If the owner says yes,** the sample shows the skill looking through the connector directory, confirming the absence of a native ServiceTrade connector and locating the tool on Zapier with work-order actions. It then sends a link to the owner. Signing in is the owner's step: Priya clicks the link and signs in on Zapier's own page.

**If the owner declines or defers,** the Branch B criteria apply. Claude accepts what the owner decided and goes on to the next category of tool. When the sample owner Dev answers "CSV for now. I'll think about the connection," Claude leaves the option open with the phrase "connect Pipedrive" and asks about email next.

**How much should Claude say about the products involved?** Very little. The Branch B checklist allows no paragraph-long descriptions of any product.